**The environment key reaches every session**

The environment key, held in `ANTHROPIC_ENVIRONMENT_KEY`, grants access to all sessions in a self-hosted Claude Managed Agents (beta) environment. That scope makes it unsuitable for a sandbox that serves one session, since the agent's commands can read the environment variables of the worker there. Leave the key with the poller on the host. Inside the sandbox, the worker authenticates with the work item's secret, a credential Anthropic issues for that session.